A candidate that might be your upload, but cannot be confirmed, does not count as yours in Claude Platform's Plugins API. Take a pipeline whose runs share a key: after a lost response it finds a newer version, reads `release_notes` to match it against the build, and gets `null`. The pipeline cannot tell who uploaded it, so it must not continue with that version. The rule for every such uncertain case is to treat the plugin or version as not yours.